The example request for Delete Session (Amazon Bedrock), the Claude API beta endpoint that permanently deletes a Managed Agents session, sets two Anthropic headers:

```bash
-H 'anthropic-version: 2026-10-21' \
-H 'anthropic-beta: managed-agents-2026-04-01'
```

The `anthropic-version` header carries `2026-10-21`, and the `anthropic-beta` header carries `managed-agents-2026-04-01`. The endpoint defines each of these headers as optional.